A solo developer behind an open-source static site generator has a research agent defined, but the details of running it (which environment, what to say first, when, and for how much) live in a shell script and her memory.

A Claude Managed Agents deployment file gathers those details in YAML. The Field monitor quickstart's "Weekly field digest" has seven fields and refers to its agent and environment by relative file path:

```yaml
name: Weekly field digest
agent: "./agent.md"
environment_id: "./environment.yaml"
vault_ids: []
initial_events:
  - type: user.message
    content:
      - type: text
        text: |-
          Run your scan for the past 7 days and write this week's digest.
schedule:
  type: cron
  expression: "0 9 * * 1"
  timezone: America/Los_Angeles
budget:
  type: limit
  max_list_cost:
    currency: USD
    amount: "500"
```

Note that `environment_id` holds a path here, just as `agent` does. The budget amount is in cents, so `"500"` is $5.